**Worked Example: A Muted, Video-Off Bot on the Zoom Windows Meeting SDK**

Suppose a developer wants a bot that enters a Zoom meeting, hears the audio and keeps itself muted. The Windows Meeting SDK sample in the Zoom plugin for Claude (anthropics/knowledge-work-plugins) contains the pieces.

The bot does not log in, so its `JoinParam` uses the user type `SDK_UT_WITHOUT_LOGIN`. The meeting details go into a `JoinParam4WithoutLogin` struct reached through `joinParam.param.withoutloginuserJoin`, where `psw` holds the passcode:

```cpp
joinParam.userType = SDK_UT_WITHOUT_LOGIN;
JoinParam4WithoutLogin& param = joinParam.param.withoutloginuserJoin;
param.meetingNumber = meetingNumber;
param.userName = userName;
param.psw = passcode;
param.isVideoOff = true;   // Bot typically joins with video off
param.isAudioOff = false;  // But audio on to hear
```

The last two lines reflect the usual bot setup: no video, with audio enabled for listening.

Muting happens later, inside `SetupControllers()`, which runs once the status is `MEETING_STATUS_INMEETING`. It obtains the `IMeetingAudioController` and, if the pointer is not null, calls `JoinVoip()` followed by `MuteAudio(0, true)` to mute itself.

That status arrives through the bot's `IMeetingServiceEvent` listener, where the logic lives in `onMeetingStatusChanged`. The sample overrides the other callbacks and leaves them empty. These are `onMeetingStatisticsWarningNotification`, `onMeetingParameterNotification`, `onSuspendParticipantsActivities`, `onAICompanionActiveChangeNotice`, `onMeetingTopicChanged`, `onMeetingFullToWatchLiveStream` and `onUserNetworkStatusChanged`, along with one guarded override:

```cpp
#if defined(WIN32)
    void onAppSignalPanelUpdated(IMeetingAppSignalHandler* handler) override {}
#endif
```